**Q: What's the shape of a Claude chaining workflow? How does data move through it?**

Data moves in a straight line. A chaining workflow splits a large task into smaller sequential subtasks, and the input passes through them in a fixed order before the final output appears. With three tasks, the order is Input, Processing Task 1, Processing Task 2, Processing Task 3, Output.

For a concrete case, consider part of a social media video tool built on Claude. Trending topics come in, Claude selects the most interesting one, Claude researches it, and Claude writes a short-format video script. Some processing between the tasks can also be done without a language model.